The Claude Enterprise Analytics API and the Claude Code Analytics API are Anthropic's two analytics APIs. Both return aggregated usage and cost figures, meant for IT, FinOps, and platform teams. They differ from the Compliance API, which returns per-event records and serves security, legal, and compliance teams.